An insurance regulator reviewing a disputed payout needs to know who made the call, why, and whether software acted alone. For carriers on DXC Technology's Assure platform, Anthropic's case study says that record exists by default: each action is logged, traceable and replayable end to end. DXC executive Bill Pieroni put it this way: "Every action is recorded: who decided, what basis, what moment, whether it's a person or the agent." A regulator can therefore reconstruct any decision from start to finish. The case study also describes limits on the software. The Claude-powered agents in Assure operate inside set authority levels, and humans own the checkpoints on calls that carry material, legal or financial weight.